**Lecture notes: where Claude helps during a lawsuit**

Litigation produces two large piles of reading: the documents exchanged in discovery, and the law that bears on the dispute. Claude, a large language model, can summarize material from both.

*The discovery pile.* Reviewing documents by hand at this scale can be slow and expensive. Claude processes and summarizes vast amounts of legal documents rapidly, so the time and cost of review fall significantly. Litigation discovery is one of the tasks where efficiency is crucial and this capability is particularly valuable; due diligence and contract analysis are others.

*The research pile.* Case law, statutes and legal commentary also come in large volumes. Claude can analyze them quickly and perform three jobs: identifying relevant precedents, extracting key legal principles, and summarizing complex legal arguments. Faster research leaves legal professionals free to concentrate on higher-level analysis and strategy development.

*Fairness as a test of quality.* A lawsuit involves opposing positions, which makes the success criterion called bias and fairness easy to picture. A summary should give an unbiased and fair depiction of the legal arguments and positions. When reviewing Claude's summary of a contested matter, check how each side's argument is presented.

*Verification.* Claude can be prompted to attach accurate citations to all the legal points it references. With citations in place, an attorney can more easily review the summarized information and confirm it.